A pub-quiz company fact-checks its trivia questions with a browsing agent built on Claude. Nearly all checks are routine, yet a few run on and on and dominate the monthly spend. This pattern, routine work with a long cost tail, is one of two situations in which an orchestrator came out ahead in Anthropic's measurements. An orchestrator is a frontier model that delegates subtasks to lower-cost workers.

The evidence has limits. It comes from an easy slice of the BrowseComp benchmark, on earlier models, and it covers only problems that the delegated configuration answered correctly in every run. Questions that delegation sometimes got wrong are outside it. So measure this case first on real trivia questions, and track accuracy along with cost, before moving the checker to multiagent orchestration in Claude Managed Agents.